On Monday morning, a lab technician finds that the add-on she dragged into Claude Desktop last month has stopped working. On the **Extensions** page it reads **Disabled**, with the line **Not allowed in your current organization.**

That add-on is a desktop extension, a local MCP (Model Context Protocol) server that runs on her machine. The message means Claude Desktop turned it off. On Team and Enterprise plans, an organization can limit which extensions its members install, so the fix lies with an Owner of the organization.

In general, a member asks an Owner to allow the extension. Her case is slightly different because she installed it from an `.mcpb` file. She should ask an Owner to upload the extension and add it to the allowlist, after which she can install it from the directory through **Browse extensions**.